**Q: How far off can OEE really get if an unknown component is filled in with 1.0? A number would help me explain it.**

The OEE reference in the Claude for Manufacturing daily-production-report skill works through a hypothetical plant that has no routing standards, so its performance is unknown. Filling the gap with 1.0 gives:

```
Availability 0.78 × Performance [unknown as 1.0] × Quality 0.96 = 75%
```

That 75% looks like a decent day, but it is arithmetic on a value nobody measured. A real performance of 0.71 would have made OEE 53%. The skill tells Claude instead to report availability of 78% and quality of 96%, explain that there is no ideal cycle time to compare against, and say the composite is unavailable.